**`issuer`, `grant_types_supported` and `token_endpoint` requirements**

`issuer`, `grant_types_supported`, and `token_endpoint` are the three fields needed in the RFC 8414 or OpenID Connect metadata of an authorization server that accepts workload authorization grants from a self-hosted Claude Managed Agents deployment. `issuer` is exact, `grant_types_supported` includes the JWT bearer grant type (RFC 7523), and `token_endpoint` is an `https` URL with no query. The metadata is served without a redirect. If the token endpoint is on a private address, it must share the issuer URL's host.